**Tools not listed in Tool policy**

**Tool policy**, the per-tool on and off switches for a connector that a Claude for Government administrator adds, applies only to the tools it lists. Unlisted tools, including tools the server adds later, have no rule from the organization, so the user's own choices decide whether Claude asks first. A tool with the **Widget tool** badge is treated as not listed while it is on. A connector's widgets can use unlisted tools without asking the user.